**Q: What does a GREEN rating mean in /review-contract output?**

Step 5 of the /review-contract skill in Anthropic's legal plugin classifies each deviation from the organization's playbook in three tiers. GREEN means Acceptable: the clause aligns with or is better than the standard position, or is a minor, commercially reasonable variation that does not materially increase risk. GREEN items are noted for awareness, and no negotiation is needed. The skill offers three illustrative examples. One is a liability cap of 18 months of fees against a 12-month standard, which is better for the customer. Another is a 2-year mutual NDA term against a 3-year standard. The third is governing law in a well-established commercial jurisdiction close to the preferred one.